A timestamp like `2026-12-02T06:41:19.305127Z` on a storage or encryption key event from Claude Platform organization webhooks (beta) calls for two precautions. Parse it with code that accepts fractional seconds, since they can be present. And read it as the time of Anthropic's first attempt to send the event, which is not the time the bucket check ran or the time the customer-managed key failed or recovered. The field is `created_at`, and this meaning applies to both the `external_storage.*` and the `external_key.*` event types.